**Can Claude for Healthcare get diagnosis codes out of a clinical note?**

Yes, through the `icd10-cm` skill. Aimed at payers and providers, it turns clinical notes into claim-ready ICD-10-CM diagnosis codes via the ICD-10 connector, one of the hosted MCP servers the plugin connects with no setup. The top-level README of Anthropic's anthropics/healthcare repository describes the skill as extracting billable codes from a note "the way a professional coder builds the claim." The plugin is experimental, provided for evaluation against test or sandbox systems, and should not drive coverage decisions without qualified human review.